**Generating and publishing API docs from an agent**

Someone who has a collection or an OpenAPI spec and wants documentation generated from it can do that work through the Postman plugin for Claude. The same need may extend to publishing the API docs, sharing a link to them, or defining or improving the API contract itself. The plugin's marketplace listing on claude.com assigns all of these tasks to the component named `api-documentation`.